**Claude Academy "Introduction to evals": how many quizzes, how long, and what comes after?**

There is one quiz. Claude Academy labels it "Course quiz" and marks it as "Quiz 1 of 1" for the "Introduction to evals" course, with a listed time of 10 minutes.

The quiz sits in the last part of the course, "Quiz and next steps", and it follows the lesson "Evals in production: CI, batch, and drift". The item after the quiz is the "Completion badge", which is the final entry in the course outline.